Package Tracker, with state ID `package_tracker`, is one of the TypeScript example use cases in the UI State and Components Specification, a design spec for the email agent demo in anthropics/claude-agent-sdk-demos. It has two listeners, which are scripts that update state from emails. `shipping-notification-listener.ts` detects shipping emails and adds them to the tracker, and `delivery-update-listener.ts` updates status from carrier emails. The components are `package-timeline.tsx`, `delivery-map.tsx` and `package-list.tsx`. The actions are `mark-delivered.ts`, `report-package-issue.ts` for missing or damaged packages, and `track-package.ts` for manually adding a tracking number.